In Anthropic's privacy-legal plugin, the dsar-response skill checks `## Matter workspaces` in the practice-level CLAUDE.md. Matter workspaces are disabled by default for in-house users, and the skill then uses practice-level context. When they are enabled and no matter is active, Claude is told to ask which matter applies; the user runs the command below or says `practice-level`.

```
/privacy-legal:matter-workspace switch <slug>
```

Claude loads the active matter's `matter.md`, writes outputs to `~/.claude/plugins/config/claude-for-legal/privacy-legal/matters/<matter-slug>/`, and never reads another matter's files unless `Cross-matter context` is `on`.